**Q: I'm mostly interested in the sales and marketing commands in Anthropic's Small Business plugin: building pipeline, the Monday marketing run, and reactivating customers. What does each need before it starts?**

`/grow-pipeline` needs two things: either Apollo or Clay, plus HubSpot.

`/marketing-monday` needs any one of PayPal, Shopify or HubSpot. Connecting TikTok Ads adds the paid-spend layer.

`/reactivate` starts with any one of three categories: a CRM (HubSpot, Monday.com, Salesforce or Zoho CRM), a payments connector (PayPal, Square or Stripe), or a storefront (Shopify or Square). A ledger, meaning accounting software such as QuickBooks or Xero, and a support desk are extras that add invoice and service history.